"Zoom Phone Smart Embed CRM Integration", a guide in the partner-built Zoom plugin for Claude, names four high-value use cases for joining Zoom Phone to a CRM:

- Click-to-call from an account or contact table.
- Post-call disposition and notes sync.
- SMS follow-up with status tracking.
- Real-time supervisor dashboards using webhook updates.

The plugin is part of Anthropic's knowledge-work-plugins GitHub repository, and this guide covers workflows that combine Smart Embed, OAuth-authenticated Phone APIs, and webhook/event ingestion.